**Turning down a member's request for more usage credit**

An admin working through the queue of member requests for higher spend caps will sometimes decide against one. Declining it takes the request's `slir_` ID and a key that holds `write:spend_limits`, and the reply is the SpendLimitIncreaseRequest with its status set to `denied`. The Claude Enterprise Admin API, a public beta for Enterprise plans that have usage credits on, handles this decision with:

```
POST /v1/organizations/spend_limit_increase_requests/{spend_limit_increase_request_id}/deny
```